Every morning, Dmitri, a data engineer at an insurance company, pastes the same few export lines into a fresh terminal before starting Claude Code. One day he forgets, and the session can't get past the corporate proxy. He would like the values stored somewhere that doesn't depend on his memory.

Claude Code's enterprise network variables don't have to come from the shell. The proxy, Certificate Authority (CA), and client certificate variables can also be set in `settings.json`, Claude Code's settings file. Dmitri can put values such as `HTTPS_PROXY` and `NO_PROXY` there instead of exporting them by hand each time.

This route has limits in cloud sessions and in Desktop sessions, so a value in `settings.json` should not be assumed to behave the same way in those session types.